**Product coverage of the task budgets beta**

The task budgets beta lets a developer hand Claude an advisory token total that the model paces against over a full agentic loop of thinking, tool calls, tool results and output. It works through the Messages API with the `task-budgets-2026-03-13` header and a supported model. Three Anthropic products do not have it: Claude Managed Agents, Claude Code and Cowork. For Managed Agents there is a separate spending control, session budgets, and teams building there should use it to cap what an agent spends.